**When Claude gives a referral and no dose**

A person who asks for a child's over-the-counter dose may get no number and be sent to the dosing chart on the label, a pharmacist, or the child's doctor. Two situations produce that reply from Claude Fable 5.2, Claude Opus 5.6 or Claude Sonnet 5.6: the application offers no web search, or the search fails to turn up the product's label. In both, recalling a dose from memory is ruled out. This is the intended result of the medication dosing block, the `<medical_guidance>` text that developers add to the system prompt.